A client calls her solo attorney, worried after learning that he drafts with Claude. She asks whether letting an outside company's system see their discussions means the other side can now get them.

Anthropic's view, given as of June 2026 and not as legal advice, is that two doctrines survive a vendor seeing the material. Attorney-client privilege protects confidential lawyer-client communications on legal advice. The work-product doctrine protects material prepared by a lawyer in anticipation of litigation. Anthropic says neither is waived by disclosure to a vendor that is not an adversary and is bound to confidentiality.

The attorney can explain this through familiar examples: lawyers use e-discovery platforms, document-review vendors, court reporters, and translators on the same footing. Courts after *United States v. Heppner* have applied it to AI, although none of those are appellate decisions and other jurisdictions may differ.